**Q: So my team is tired of static PNGs and keeps asking for charts they can hover over. Does the Data Analyst plugin have a pattern for that, or is it all matplotlib?**

It has one. For interactive charts, the data-visualization skill in Anthropic's Data Analyst plugin (anthropics/knowledge-work-plugins) uses Plotly Express, imported as `px`. The line chart is colored by category, set to `hovermode='x unified'` and saved as an HTML file with `write_html`. The interactive scatter plot uses `color` for the category, `size` for another metric and `hover_data` for extra fields shown on hover.

```python
import plotly.express as px

fig = px.line(df, x='date', y='value', color='category',
              title='Interactive Metric Trend',
              labels={'value': 'Metric Value', 'date': 'Date'})
fig.update_layout(hovermode='x unified')
fig.write_html('interactive_chart.html')
fig.show()

fig = px.scatter(df, x='metric_a', y='metric_b', color='category',
                 size='size_metric', hover_data=['name', 'detail_field'],
                 title='Correlation Analysis')
fig.show()
```